**From raw reviewer output to a verified result**

Suppose three reviewer threads return five findings, two of which describe the same lost update. Forwarding all five unchanged is not what happens in a Claude Managed Agents (beta) multiagent session built around specialists. Repeats are merged, and each claim is compared with the actual code. The agent doing this is the one that made the original change, briefed the test writer with a task that stands alone, and will produce both the fix and the summary: the lead, meaning the coordinator of the session.